Nesting one coordinator under another isn't possible in Claude Managed Agents (beta). Consider a research agent that delegates to its own helpers: a second agent can neither add it to a roster nor offer it to workflow runs through `workflows.predefined_agents`. Agents intended as roster members or listed workflow agents have to be ones without multiagent settings of their own. The deciding factor is whether the agent has `multiagent` set, and both types of that block count.